While reviewing a teammate's Python agent, Marcus notices a line in the system prompt telling the model to call a callback that was registered on the `UserPromptSubmit` event. He wonders whether the model can do that at all.

It can't. The Claude Agent SDK has two mechanisms that differ in visibility. A tool appears in the model's tool list, so the model is aware of it and can choose to call it. A hook, which is a Python callback that the SDK fires automatically on lifecycle events, is invisible to the model; the model doesn't know it exists.

Marcus deletes the instruction, since the hook fires without being asked. What the hook supplies still reaches the model: text returned as `additionalContext` is woven into the system context before the message goes out. For anything the model should invoke by choice, he suggests defining a tool with the `@tool` decorator.